A `"between_tools"` request to Claude Sonnet 5.5 on the Messages API has a simple result when no tools are attached: the response consists of text and nothing else. The value is set on `thinking.type` and turns off Claude's up-front thinking, the reasoning that would come before the answer. It is accepted at `high` effort or lower. Progress updates, which this setting otherwise still delivers as thinking blocks, are not part of a tool-free response.